**Why the connector form switches to "Your own OAuth client"**

An Owner who adds a connector for a tunneled MCP server in Claude Enterprise may see the form select **Your own OAuth client** after enabling a setting. That selection is expected: it happens when **Tunnel OAuth configuration**, the setting that stores OAuth endpoint URLs for MCP tunnel sign-in, is switched on. A client you registered yourself is one of two choices to use with this setting, and dynamic client registration is the other.